**Moving old sessions off a single machine**

Beatriz prototyped a research assistant on one server, where months of sessions now sit on the local disk. She is scaling to several workers backed by a remote database and wants the history to come along. Her first plan was a script that parsed the session files and inserted rows by hand.

The Claude Agent SDK for Python has a function for this migration. Version 0.1.65 added `import_session_to_store()`, which replays a local on-disk session into any `SessionStore` adapter. A `SessionStore` is the SDK's protocol for storing session transcripts, and the function was added to enable migration from local storage to remote stores.

Because it accepts any adapter, Beatriz can point it at the one for her database. She calls `import_session_to_store()` for each local session she wants to keep.